`AnthropicBeta`, `Model` and similar enum-like types in the Anthropic Java SDK are open classes, which means that their set of values is not fixed the way a Java `enum`'s is. The reason is forward compatibility. A plain `enum` is not trivially forward compatible, and using one could cause a runtime exception after the Claude API is updated to respond with a new enum value.